**Calling Get Project Usage with curl**

Get Project Usage is a beta Claude API endpoint that returns activity metrics for each project in the new projects experience. A minimal call has no query parameters and sends the API key as a Bearer token in the `Authorization` header:

```bash
curl https://api.anthropic.com/v1/organizations/analytics/projects \
    -H 'anthropic-version: 2026-10-21' \
    -H "Authorization: Bearer $ANTHROPIC_API_KEY"
```

The key in `ANTHROPIC_API_KEY` needs the `read:analytics` scope, and the organization has to be on a Claude Enterprise plan. Classic projects are reported by `/apps/chat/projects` instead.